The website-redesign component is one of the two parts of the Website Redesign & Landing Page Design plugin in the Claude marketplace. Its description covers three kinds of request: a new version of someone's homepage or online shop, a landing page for a business, or a website modeled on one that the user links.